A nonprofit's program director approved a small volunteer-scheduling feature months ago, and it still has not shipped. She suspects the project has grown but cannot point to how. The write-spec skill in Anthropic's product-management plugin calls this scope creep and lists five signs to check against. First, requirements keep getting added after the spec is approved. Second, "small" additions accumulate into a significantly larger project. Third, the team is building features no user asked for, the "while we're at it..." habit. Fourth, the launch date keeps moving without explicit re-scoping. Fifth, stakeholders add requirements without removing anything. She can compare the approved spec with the current work list, look at how the launch date has shifted, and ask whether any request was ever traded for a cut. Each match corresponds to one of the five signs.